Dana maintains a front-end repository whose `package.json` scripts call `npm install`, and she runs those scripts with pnpm 10. Claude Code broke under npm 12 with `Error: claude native binary not installed.`, and a colleague suggested adding the package to `allow-scripts`, the user npm setting that lets its install scripts run.

That fix is wrong for her setup. pnpm 9, pnpm 10, Yarn 1 and some other tools pass the setting to such scripts, and on npm 12.1 and later those installs can fail with `EALLOWSCRIPTS` once it is saved. Dana should use Claude Code's native installer, then uninstall the npm package:

```bash
curl -fsSL https://claude.ai/install.sh | bash
```

The native installer is also the route for anyone with a local install in `~/.claude/local`, since the `allow-scripts` fix is meant for global npm installs.